Hookify rules (from the hookify plugin in anthropics/claude-plugins-official) are changed by editing their `.local.md` file. According to the plugin's writing-hookify-rules skill, refining a rule means adjusting its pattern or message and testing at once, since changes take effect on the next tool use. A rule can be switched off in two ways. Deleting the `.local.md` file removes it permanently, and this frontmatter setting disables it temporarily:

```yaml
enabled: false
```